A landscaping company's quote-drafting agent has 40 half-finished garden plans sitting in sessions that nobody has opened for twelve days. Automatic file deletion has been paused since the team rolled back self-hosted Claude Managed Agents, and the operator expects the countdown to restart from zero when it resumes.

It doesn't restart. The feature is idle cleanup, which deletes a session's `/workspace` files once the session has been idle for a set time. Days with cleanup off count as idle time. With a 7-day limit, the twelve-day-old sessions are already past it, and they can lose their files within minutes of the limit being applied.

The operator should copy every plan worth keeping first and only then put the limit back. That step also has to wait if the deployment runs 0.17.x or earlier, or if a backup was restored less than one idle limit ago.